**Claude Agent SDK plan mode, Python: in what order should I look for the plan, and what if it's nowhere?**

An agent running with `permission_mode="plan"` can put its plan in different places, so the Claude Cookbook chief of staff notebook uses a priority-based fallback. It tries the message stream first, captured Write tool calls second, and Claude's internal plan directory `~/.claude/plans/` third.

```python
final_plan, plan_source = extract_plan_from_messages(plan_content)
if not final_plan and write_tool_content:
    final_plan, plan_source = extract_plan_from_write_tool(write_tool_content)
if not final_plan:
    final_plan, plan_source = extract_plan_from_claude_dir()
```

Those three functions are helpers defined in the notebook, one per location, not SDK APIs. The lists `plan_content` and `write_tool_content` hold streamed text and Write tool content. When every location comes up empty, the notebook raises a `RuntimeError` listing the sources checked and any paths the Write tool tried to save to.